When the aim is translational and specific, such as treating a particular disease, a researcher can hold that aim steady and accept any validated approach to reach it. Leaving the system and the tool open allows several approaches to be tried and different models to be used for testing. The Parameter Fixation Strategy reference in Anthropic's bio-research plugin lists this among its four common choices under the name "Fix the Application".